`session.status_idled`, with a final "d", names a webhook in Claude Managed Agents (beta). Drop the "d" and you have `session.status_idle`, the event type that you filter on when listing a session's events. The webhook fires on every transition to idle, no matter the cause, so receiving it does not tell you the reason. Look up the event for that.

```text
webhook:     session.status_idled
event type:  session.status_idle
```